**When your gateway has no model list endpoint**

Some self-hosted LLM gateways handle `POST /v1/messages` but don't implement the optional `GET /v1/models`. Claude Desktop on third-party (3P) still works with them if the administrator lists the models by hand and writes each one with the complete ID that the gateway accepts. Those IDs go in `inferenceModels`, and every entry needs one. With such a list in place, the app doesn't request `/v1/models` at all, unless `modelDiscoveryEnabled` is `true`.